**Q: Slash command takes a config file path. What if the file isn't there?**

Test for it first. The file existence check pattern in the command-development skill of the plugin-dev plugin (anthropics/claude-plugins-official) runs an inline bash test on `$1`, the first argument of the Claude Code slash command:

```markdown
---
description: Process configuration
argument-hint: [config-file]
---

Check file exists: !`test -f $1 && echo "EXISTS" || echo "MISSING"`

If file exists:
Process configuration: @$1
Otherwise:
Explain where to place config file
Show expected format
Provide example configuration
```

The test prints `EXISTS` or `MISSING`. If the file exists, the example processes it with the file reference `@$1`. If it is missing, the command has Claude explain where to place the config file, show the expected format and provide an example configuration.